Yuki's nightly sync job tries `page=1`, `page=2` and so on to walk through the workspaces on a telemetry destination, the way her company's older internal services work. That numbering doesn't match how the Claude API pages this list.

List Telemetry Destination Workspaces uses a cursor. The optional `page` query parameter takes an opaque string, copied from the `next_page` field of a previous response. Yuki leaves `page` out on the first request, then passes each `next_page` value back unchanged:

```
GET /v1/organizations/telemetry_destinations/{destination_id}/workspaces
GET /v1/organizations/telemetry_destinations/{destination_id}/workspaces?page=<next_page value>
```

Her loop stops when `next_page` is null, which marks the last page. Because the cursor is opaque, the job neither parses it nor builds one itself. Each page holds 20 entries unless she sets `limit`, which ranges from 1 to 1,000.